# Five mistaken beliefs about Claude API failures, corrected

**"An SDK call sends my request once."** A Claude SDK client tries up to three times by default: one original attempt and two retries. The client setting `max_retries` changes the retry count, and `0` switches retrying off. It is spelled `maxRetries` in TypeScript and PHP, `.maxRetries()` in Java, `MaxRetries` in C#, `option.WithMaxRetries()` in Go, and `.max_retries()` in Rust.

**"Only server errors are retried."** If the response lacks an `x-should-retry` header, the SDK repeats the request after connection errors, timeouts, 408, 409, 429, and any status from 500 up. The Go SDK retries some create methods in fewer cases. Absent a `retry-after` header, the pause follows exponential backoff from 0.5 to 8 seconds.

**"All endpoints share one size limit."** The first-party Claude API allows 128 MB for the Messages API, 128 MB for the Token Counting API, 256 MB for the Batch API, and 500 MB for the Files API. Those numbers apply to the first-party API, and the API overview covers other platforms.

**"The API servers inspect an oversized request and reject it."** On the first-party Claude API, Cloudflare answers with 413 `request_too_large` before the request gets to those servers. Python and TypeScript code catches `ContentTooLargeError`, and C# code catches `AnthropicContentTooLargeException`.

**"The base exception catches everything."** `APIError` in the Python and TypeScript SDKs takes in error responses, error events in a stream, client timeouts, and connection failures before a response arrives. A stream that drops partway escapes it. In C#, `AnthropicException` has two gaps: a dropped stream and a client timeout.